**What exactly does the lockout check test when I hit Save on the Claude IP allowlist?**

One thing: the address you're connecting from right now. On save, the settings page for the IP allowlist (beta) compares your current address with the list to make sure you aren't about to lock yourself out.

It does not test your servers, your teammates' addresses, or an address you might use later. Suppose you save from the office with only the office range listed. The check passes, yet a production server in a data center or a colleague at home would be denied, and so would you if you connected from another network tomorrow. Covering those networks is up to you, so list them before saving.